**`user_profile_not_billable` or `linked_organization_spend_limit_reached`: what each says about billing state**

In Claude Platform OAuth linked billing (beta), these two codes separate two billing states of a customer's organization. `403 user_profile_not_billable` goes to an organization that linked to your app before setting up billing. `402 linked_organization_spend_limit_reached` goes to one whose billing exists but holds no credit when the Claude API request arrives. For these causes the remedy is shared: the customer buys credits on the Billing page of the Claude Console. The purchase may not apply immediately, so seeing either code again soon afterward means retrying later.